**Review checklist for a playground built with the `playground` skill**

The `playground` skill in Anthropic's claude-plugins-official repository sets core requirements for every playground, its term for an interactive HTML page with controls, a preview and a prompt to copy. These questions pair the requirements with the mistakes that the skill warns against.

- **Is it one file?** All CSS and JavaScript must be inlined in a single HTML file. External dependencies are ruled out because a playground relying on a CDN is dead when the CDN is down.
- **Does the preview respond at once?** Each control change must trigger an immediate re-render. The page has no "Apply" button.
- **Does the prompt read as an instruction?** A value dump is a mistake, and the output should be natural language. It names only the choices that differ from the defaults, updates live, and carries enough context to be actionable without the playground.
- **Does copying give feedback?** The copy button writes to the clipboard and shows a brief "Copied!".
- **Does it look good on first load?** Sensible defaults keep it from starting empty or broken. It also needs 3-5 named presets, each snapping all controls to a cohesive combination.
- **Are there too many controls at once?** The remedy is to group them by concern and hide advanced ones in a collapsible section.
- **Is the styling right?** The skill calls for a dark theme with minimal chrome, a system font for the UI, and monospace for code and values.